**Writing entries for a pinned MCP tool list**

When an MCP server called `calendar` lists a tool as `list_events`, a pinned listing in the Claude beta Messages API must call it `list_events`, without `calendar` attached to the front. The input schema is likewise carried over exactly as the server gave it, while the description can be supplied or left out. These three fields, `name`, `input_schema` and `description`, make up a `BetaMCPToolParam`, the element type of the `tools` array in an `mcp_toolset`.

```json
{"name": "list_events", "input_schema": {"type": "object"}}
```